**My manager wants a yes or no: do our self-hosted Claude Managed Agents sandboxes on GKE need migrating? How do I decide?**

Run two checks, and answer yes if either shows `v1alpha1`. GKE's automatic upgrades replace the Agent Sandbox add-on's `v1alpha1` API with `v1beta1`, so sandboxes on the old API have to move. The first check covers the cluster: print the stored versions of the Agent Sandbox CRDs (`sandboxes`, `sandboxclaims`, `sandboxtemplates` and `sandboxwarmpools`). The second covers each install of the sandbox chart:

```bash
helm get manifest cma --namespace cma
```

In the output, read the API version of the `SandboxTemplate` object. Repeat this for every environment, using that environment's own Helm release and namespace. Your GKE version then determines the migration path.